For his sports fan app, Kwame wrote a keyword filter that triggers a web lookup whenever a question contains "latest" or "recent". The list keeps growing and still misses phrasings.

Tool use in the Claude API can make that decision instead. With `tool_choice={"type": "auto"}`, Claude chooses whether to call a provided tool, guided by a detailed system prompt. The Claude Cookbook "Tool choice" notebook (published May 15, 2024) tried this on Claude Haiku 5.5 (`claude-haiku-5-5`) with a demo tool named `web_search`. Its prompt gave today's date and told Claude to search only for queries it could not confidently answer.

Asked "Who won the superbowl in 2022?", the model answered from its own knowledge, naming the Los Angeles Rams, with no tool call. Asked "Who won the most recent Super Bowl?", it called `web_search` with the topic `Super Bowl LX winner February 2026`. Kwame can define a similar tool and write comparable instructions.